**Enabling Resumable Messages in the Message Batches API**

*New to Claude batches. I want long generations to be continuable if they get cut off. Is there a switch on the batch?*

Two pieces are needed, one per batch and one per request. Resumable Messages is in beta, so send the `resumption-2026-10-08` beta header every time you create a batch. If you work through an Anthropic SDK, call the beta batch methods. Then add this field to the `params` of each request you might want to resume:

```json
"resumption": {"type": "enabled"}
```

The header goes on each batch, including the later batches that continue a paused turn. The `resumption` field is placed request by request, so you choose which requests in the batch get it.